A knowledge manager writing a short guide for her firm's lawyers wants to list exactly which tools Claude uses when it researches the law and works with citations through Clio. The Clio plugin's research and citation tools include these seven:

```
start_research
search_legal_documents
get_legal_document
search_courts
match_authority
get_authority_match
show_cited_authorities
```

They sit alongside the plugin's described abilities to search case law, legislation and commentary in Clio Library, read the full text of any decision or statute, hand harder questions to Vincent, Clio's legal AI agent, and verify the authorities cited in a supplied document. She notes in the guide that the plugin requires Clio Work and that jurisdictions depend on the plan.